A product counsel is tempted to start typing a standard reply straight away, but an earlier attempt produced text that suited neither the readers nor the pace of the requests. She wants to know what to settle first.

The Template Creation Guide in the legal-response skill, part of Anthropic's Legal Productivity Plugin in the knowledge-work-plugins repository, opens with two steps of questions that come before any drafting. The first defines the use case: what type of inquiry the template addresses, how frequently it comes up, who the typical audience is, and what the typical urgency level is.

The second identifies required elements: what information must be included in every response, what regulatory requirements apply, and what organizational policies govern this type of response. Only after these answers does the guide move to defining variables in step three and drafting the template in step four.